**Troubleshooting: cache misses on system and messages in a Claude API agent that uses tools**

*Symptom.* An agent with prompt caching enabled stops reading its system prompt or conversation history from cache on some turns. The Claude API caches in the order `tools`, `system`, `messages`, so the set of levels that missed narrows down the cause.

*Both the system and messages caches missed.* Compare the failing request with the one before it and look for the web search tool. If it appears in one and is absent from the other, that toggle explains the miss, since enabling or disabling web search invalidates those two caches. Run the same check for web fetch, whose toggling costs the same two levels. The fix is to decide once whether the conversation has each tool and hold that choice steady.

*Only the messages cache missed.* In a computer use agent, check whether the conversation went from having screenshots to having none, or the reverse. Screenshot presence affects the messages cache. A browser use agent is subject to the same effect. Changes to `tool_choice` or `disable_parallel_tool_use` also invalidate this level, so rule those out too.

*Everything missed.* Look for an edited tool definition, which invalidates the tools, system and messages caches together.

*A suspect to set aside.* If the agent also runs code execution, the state of its container is a separate matter. Container state is independent of the prompt cache, so spend the investigation on differences in the request contents.